**Q: `anthropic.MessageParamRoleUser` is undefined since I upgraded the Claude API Go SDK to v2. How can I tell who a message is from?**

Version 2 (API version `2026-10-21`) deletes the `MessageParamRole` and `BetaMessageParamRole` types along with their constants. `MessageParam` is now a union with the fields `OfUser`, `OfAssistant`, and `OfSystem`, so look at which one is non-nil:

```go
// Before (v1)
if message.Role == anthropic.MessageParamRoleUser {
	blocks = message.Content
}

// After (v2)
if message.OfUser != nil {
	blocks = message.OfUser.Content
}
```

When you want the role as a value, call `message.GetRole()`. It gives you a pointer to a `string`, and that pointer is `nil` if none of the fields is set, so check it before dereferencing.